# Triage table: automatic recovery or a different fix

A Claude Messages API conversation on a model with preserved thinking (for example `claude-opus-5-5` or `claude-haiku-5-5`) returns a 400 about a thinking block. One recovery tool is `thinking.block_binding.prefix_mismatch_behavior: "drop_block"`, sent with the beta header `thinking-binding-controls-2026-08-01`, which makes the API drop thinking that failed the prefix check because earlier content changed. It fits only some situations.

| Situation | Action |
|---|---|
| Message contains "The block is bound to a different conversation", adaptive thinking is on | Switch this conversation to `"drop_block"` |
| Same error returns after that switch | The setting never reached the API; check delivery |
| Thinking is `"disabled"` or `"between_tools"` | Remove the invalid thinking by hand |
| You just removed a secret, personal data, or injected text | Remove the invalid thinking by hand |
| You can't send the setting at all | Remove the invalid thinking by hand |
| Message stops after "Invalid `signature` in `thinking` block", or says "cannot be modified" | Different error |
| Message concerns `budget_tokens`, `temperature`, or a prefilled reply | Different error |

**Row one** has a fixed procedure. Log the error, change the setting for that conversation alone, save the choice with the conversation so that every later request carries it, and send again once.

**The thinking-off row** exists because `"drop_block"` works only with `"adaptive"` thinking. Adopting it would turn thinking on and add output tokens that the app had chosen to avoid.

**The removed-content row** exists because dropping happens at the API. The history you store keeps those thinking blocks until you delete them.

**The last two rows** only resemble the binding error, and `prefix_mismatch_behavior` might do nothing for them, so a handler should leave them out of its recovery path.